**Q: Which fields are mandatory when I describe an action template in the Claude Agent SDK email-agent demo, and how do I declare its inputs?**

The TypeScript `ActionTemplate` interface, which defines a reusable pattern for a one-click action, requires four fields: a unique `id`, a human-readable `name`, a `description` and a `parameterSchema`. Only `icon`, an emoji or icon, is optional.

Inputs go in `parameterSchema`, a JSON Schema with `type: "object"` and a `properties` map. Every property needs a `type` and a `description`, and may add `enum` (an array of strings) or `default`. The `required` array of parameter names is optional.

```typescript
parameterSchema: {
  type: "object",
  properties: {
    recipient: { type: "string", description: "Email recipient" },
    subject: { type: "string", description: "Email subject" }
  },
  required: ["recipient"]
}
```